A nonprofit grant writer wants a ready-made workflow for Claude instead of building one from nothing. She picks one, likes most of it, and then discovers that she can't change a heading style she dislikes.

She is working with skills, directories of instructions, scripts, and resources that Claude loads for specific tasks. To add one that isn't in her list, she browses the directory at https://claude.ai/customize/skills and selects **Add** on the skill, installing only from trusted sources. Anything installed from the directory is view-only: she can use it, but its contents can't be edited. The way to adjust its behavior is to make her own version. If the skill's menu shows **Download**, she downloads a copy, modifies it, and uploads it as her own skill. Skills she uploads herself aren't reviewed by Anthropic.